**Account skills and plugins in provider-backed self-hosted sessions**

The skills and plugins enabled for a person's claude.ai account aren't downloaded by a self-hosted Claude Code session that sends its model requests to Amazon Bedrock or Google Cloud's Agent Platform (formerly Vertex AI). This is one of the ways such a session differs from one on the Anthropic API. It concerns self-hosted environments, which run Claude Code cloud sessions on your own infrastructure and are in public beta on Team and Enterprise plans.